To keep agency users from signing in to claude.ai by accident the first time they open Claude Desktop, IT administrators push the Claude for Government configuration profile to a device before installing the app on it, wherever they can. A fresh install without that profile connects to claude.ai. Timing matters again later: if an administrator edits the profile while Claude Desktop is open, the user has to quit the app completely (menu bar or system tray included) and start it again, because managed configuration is read when the app launches.